A 3D printing shop asked Claude to slow down the first layer in a printer profile, and all three layer types ended up slower. The line `speed = 50` appeared three times, and the shop's code swapped every occurrence.

The fix belongs in the shop's handler for the text editor tool (`text_editor_20250728` on Claude 4 and later models). Its `str_replace` command substitutes `new_str` for `old_str`, and the implementation should make sure the replacement matches exactly one location to avoid unintended edits. It should also validate all inputs to prevent unintended changes and handle errors gracefully. With several matches, it returns an error to Claude:

```json
{
  "type": "tool_result",
  "tool_use_id": "toolu_01A09q90qw90lq917835lq9",
  "content": "Error: Found 3 matches for replacement text. Please provide more context to make a unique match.",
  "is_error": true
}
```

Zero matches call for an error message too.